**Q: I've always believed that a good prompt for Claude is a thorough written description of what I want. Why bother with examples if my instructions are detailed enough?**

Some requirements are hard to put into words, however long the description gets. Examples work because they show rather than tell. You don't have to spell out every nuance of the result you want, because a sample input paired with its ideal output demonstrates that result directly.

This has two benefits. Your prompts become more reliable, and Claude can understand complex requirements that would be difficult to explain in words alone. Sarcasm in a sentiment task is a good case. Showing Claude the tweet "Oh yeah, I really needed a flight delay tonight! Excellent!" labeled "Negative" gives it a clear pattern to recognize.